**Q: I never read test transcripts while tuning my Claude app. Surely looking at test-case scores in `trajectory/scores.tsv` to decide what to fix next is harmless?**

It is still a leak. In eval hill-climbing, `trajectory/scores.tsv` shows how each case has scored across rounds. If the movement of test rows influences which cases you focus on, held-out signal flows back into the change proposal, even though no test transcript was opened.

Filter the file to train rows only before using it to pick focus cases. The train case IDs are listed in `_state.json.train_ids`. The same filter applies to what you hand an analyzer subagent. The final result is the test-set change versus the baseline, and it depends on those cases staying held out.